Reaching Claude on Google Vertex AI from PHP starts with adding the `google/auth` package. Application code cannot instantiate the Anthropic PHP SDK's Vertex AI client with `new`, because the class keeps its constructor private. The region (here `global`) and the project ID go to a static method, `Vertex\Client::fromEnvironment`.

```bash
composer require google/auth
```

```php
use Anthropic\Vertex;

$client = Vertex\Client::fromEnvironment(region: 'global', projectId: 'my-project-id');
```